The Claude API verifies the integrity of a thinking block with a signature, and in a streamed Messages response that value shows up right before the block's `content_block_stop` event. It travels in the `signature` field of a `signature_delta`. The text of the block's `thinking` field is streamed through a separate delta type, `thinking_delta`:

```sse
event: content_block_delta
data: {"type": "content_block_delta", "index": 0, "delta": {"type": "thinking_delta", "thinking": "I need to find the GCD of 1071 and 462 using the Euclidean algorithm.\n\n1071 = 2 × 462 + 147"}}
```